Among its guidance on false precision, the statistical-analysis skill of Anthropic's data plugin in anthropics/knowledge-work-plugins tells Claude to round numbers appropriately. False precision here means a figure that implies more certainty than is warranted. The skill notes that "About 5%" is often more honest than "4.73%", a comparison drawn from its illustrative churn forecast. The qualifier is "often", so the rounded form is not claimed to be better in every case.